**From endpoint path to required beta**

For certain beta APIs on the Claude API, the path being called determines which feature-specific beta header must be present, and it must be present on each request:

| Path | `anthropic-beta` value |
| --- | --- |
| `/v1/memory_stores` and sub-resources | `agent-memory-2026-07-22` |
| `/v1/tunnels` (MCP tunnels) | `mcp-tunnels-2026-06-22` |
| `/v1/agents`, `/v1/sessions`, `/v1/environments` (Claude Managed Agents) | `managed-agents-2026-04-01` |

A call to `/v1/tunnels`, for instance, carries this line:

```http
anthropic-beta: mcp-tunnels-2026-06-22
```